Duplicate and overridden styles that grow hard to follow in a large stylesheet are one price of controlling a responsive layout by hand. What the developer gets in return is exact control over layout behavior at specific viewport widths. Anthropic's October 10, 2025 article "Build responsive web layouts" describes this trade-off for manually authored CSS media queries, where rules at each breakpoint override properties set in the base styles.